Searching, creating and deleting contacts in a Fastmail account each have matching tools that Claude can use. Two are search tools, `search_contacts` and `search_org_contacts`, and the other two are `create_contact` and `delete_contact`. Together they are the contact tools of the Fastmail MCP server in the Claude marketplace, a server that uses the open MCP standard to connect AI clients with outside data and tools.